**Claude Haiku 5.5**

Claude Haiku 5.5, model ID `claude-haiku-5-5`, launched on October 7, 2026, as Anthropic's most capable model tuned for high-volume and latency-sensitive work. It has a 1M token context window and 128k max output tokens, and it offers adaptive thinking with the effort parameter. Developers can reach it on five platforms: the Claude API, Claude in Amazon Bedrock, Claude Platform on AWS, Claude Models on Google Cloud (Google managed), and Claude in Microsoft Foundry.